Customer onboarding for Claude Managed Agents workload authorization grants (short-lived agent JWTs, in beta and by request) includes steps beyond storing the issuer URL. Tell the customer which scopes to request. If customers can have several accounts, give each account an identifier, such as `acme-prod`, to set as `aud_tenant`. Also give the customer a way to decide what their agents may do: one policy for all agents, or access narrowed by workspace or agent ID.